**My serializer always emits `"state_changes": []` in the browser state block, and it's rejected. What belongs in that field?**

Drop the field when nothing happened, because an empty array is rejected. In the Claude API's browser use tool (`browser_toolset_20260801`), `state_changes` sits in the `browser_state` block, which reports tab state, and it describes the side effects of the call. It holds download events, plus one `tab_opened` entry for each tab the call opened that is still open when the call completes. The `tab_id` in such an entry must also appear in `tabs`:

```json
{
  "type": "browser_state",
  "tabs": [
    { "tab_id": "tab-3", "title": "", "url": "about:blank", "active": true }
  ],
  "state_changes": [{ "type": "tab_opened", "tab_id": "tab-3" }]
}
```

Change the serializer so it omits `state_changes` when the list is empty.